**When I rebuild the conversation to resume Claude's paused script, which blocks from Claude's reply have to come along?**

Replay the whole assistant turn as part of the full conversation history, then add your result. For programmatic tool calling on the Claude API (code execution `code_execution_20260120` or later), the replayed turn includes the `server_tool_use` block named `code_execution`, which holds the script, and the `tool_use` block with its `caller`. In Python:

```python
{
    "role": "assistant",
    "content": [
        {"type": "text", "text": "I'll query the purchase history and analyze the results."},
        {
            "type": "server_tool_use",
            "id": "srvtoolu_abc123",
            "name": "code_execution",
            "input": {"code": "..."},
        },
        {
            "type": "tool_use",
            "id": "toolu_def456",
            "name": "query_database",
            "input": {"sql": "<sql>"},
            "caller": {"type": "code_execution_20260120", "tool_id": "srvtoolu_abc123"},
        },
    ],
}
```

The `tool_id` in `caller` is the `id` of the `server_tool_use` block that made the call. The same request also needs the `container` ID and the original `tools` array.